So that there is no doubt about which diagnosis comes first on a claim, Claude is told to close its coding reply with two labeled lines, one for the first-listed diagnosis and one for secondary codes. Dots stay in, matching what the ICD-10 Codes connector returned, and any conversion a specific claims system needs is left to downstream processing. The icd10-cm-skill in the anthropics/healthcare repository illustrates this answer format as follows:

```
First-listed: E11.65
Secondary: I10, Z79.4
```